**Q: Status values for a claude-for-manufacturing quality register row? And what puts one in `blocked`?**

The required `status` field of the quality register record is an enum with four values:

- `blocked`: there is no locatable requirement
- `awaiting_approval`: the nonconformance report (NCR) is not yet `approved`
- `open`
- `closed`

The `blocked` value is tied to `requirement_cited`, a one-line field written by `ncr-writeup` that gives the document and the locator within it. A filled value looks like this:

```yaml
requirement_cited: "4471-B-drawing.pdf, p2, datum B, true position 0.002 in max"
```

When the requirement cannot be located, `requirement_cited` is null and the row has `status: blocked`.